A mobile app using PKCE (Proof Key for Code Exchange) has to hold on to its original code verifier until the token exchange, because a newly generated verifier would not match the challenge it already sent to Zoom. For Android, the PKCE guide in the partner-built Zoom plugin from Anthropic's knowledge-work-plugins repository saves the value with `putString` under the key `"pkce_verifier"` and finishes the edit with `apply()`. The secure storage it uses for this is EncryptedSharedPreferences.

```kotlin
// Store verifier in EncryptedSharedPreferences
val encryptedPrefs = EncryptedSharedPreferences.create(...)
encryptedPrefs.edit().putString("pkce_verifier", verifier).apply()
```